**Q: Building a vertical on anthropics/commerce-agents. Where do my domain-specific tools and UI go?**

Keep the tools out of the core packages. The commerce-architecture skill of the commerce-builder Claude Code plugin says not to add a domain tool to a core package of anthropics/commerce-agents. A vertical adds its UI through `PresentationExtension` and keeps the rest in its own code.

Other customization also happens from outside the core. A deployment reaches its systems by implementing one abstract class per role, `StorefrontBackend` or `MerchantBackend`. It can also pass a subclass of the role's executor as `executor_class=` on `ShoppingAgent` or `MerchantAgent` for its own `domain_error` mapping or result wording.